**Telling the Claude API which skill a version deletion applies to**

A request that deletes a skill version has to say which skill the version belongs to. The Claude API takes that information as a string placed in the URL, directly after `/v1/skills/`. The string uniquely identifies the skill, but its shape carries no guarantee, because skill IDs may come to have a different format or a different length later on. In the Delete Skill Version endpoint, `DELETE /v1/skills/{skill_id}/versions/{version}`, the path parameter that holds this identifier is named `skill_id`.